Reviewers at a Claude Enterprise organization should expect gaps when they read back a cloud session. No images come back, and neither does Claude's thinking. Some messages delivered to Claude are absent, and the `user` role alone doesn't establish that a human wrote something. What remains is the exchange of prompts, responses, tool calls and tool results, expressed as `text`, `tool_use` and `tool_result` content blocks. That record is the remote session transcript served by the Compliance API at `GET /v1/compliance/apps/sessions/remote/{session_id}/messages`.